The duplicate scan in month-end-prep, a skill in Anthropic's Small Business plugin, changes with the ledger being closed, because the skill tells Claude to scan what the ledger actually holds. For QuickBooks, that means the transaction list, after split rows have been grouped by transaction id. For Xero, it means bills and invoices rather than bank lines: same contact, same total, within 5 days, and either both unpaid or one paid inside the window. Zoho Books has the same shape as Xero, with invoices and expenses scanned as documents.